**Q: I'm building an agent with Claude Managed Agents, and the tools it needs sit on an MCP server inside our private network. Is there a supported way to bridge that, and would the same bridge serve people on claude.ai?**

Use an MCP tunnel on Claude Platform, currently a research preview. It connects a workspace to Model Context Protocol (MCP) servers in your private network, so both Claude Managed Agents and the Messages API can call them. The claude.ai part is a different setup. To use those servers from claude.ai, you create a separate MCP tunnel in Claude Enterprise, which comes with its own network requirements and its own security model. Plan the two tunnels independently.